Warp, which builds an AI-powered terminal and agentic development environment on the Claude Platform, concluded that the real issue behind its agents' weak output was lost feedback. Feedback given to an agent, no matter what its purpose, typically disappears when the session ends, which removes critical context from the agentic loop. Warp's solution was a framework based on Agent Skills (file-based encodings of knowledge) in which feedback compounds over time to refine and enhance agent output.